Priya, a junior front-end developer, wrote a `SKILL.md` file with her team's code review checklist. She had always started it by typing its slash command. One afternoon she asked Claude Code in plain words to look over her changes, and Claude pulled in the checklist without being told to.

This is the default behavior of Claude Code skills: both the user and Claude can invoke any skill. Priya can type `/skill-name` to run one directly, and Claude can load it automatically when it is relevant to the conversation. Two fields in the frontmatter, the YAML block at the top of `SKILL.md`, restrict this. With `disable-model-invocation: true`, Claude can't invoke the skill on its own. With `user-invocable: false`, only Claude can invoke it. If Priya is happy with both routes, she sets neither field.